**Respond automatically turned off**

Respond automatically, the Claude Tag setting that controls proactive replies in a channel, can be switched off. In that state Claude replies only when a person tags it. Transcript posts from a call recorder are ignored, even though the recorder includes @Claude in them, and they stay ignored until someone in the channel turns Respond automatically back on.